An events agency has a public Slack channel for next spring's conference. The organizers plan to bring Claude in on Monday, and their Claude Tag admin, Dele, wants its access ready beforehand. The channel has no page in the settings yet because Claude isn't in it.

Dele can create the page early. On the **Channels** tab at `claude.ai/admin-settings/claude-tag`, he types at least two characters of the channel's name in the search field. Public channels without a page are listed under **Channels Claude isn't in**. He selects **Add Claude here** to create the channel's page, then adds bundles (the units of access Claude uses in a channel) to it.

Despite its label, **Add Claude here** doesn't add Claude to the channel. The page's settings apply only once someone adds Claude to the channel in Slack, which the organizers still need to do on Monday.